**Will the events I post to a Managed Agents session show up in my traces?**

*First week with Claude Managed Agents, so apologies if this is obvious. My backend uses the Anthropic SDK to push events into a session, and I'd like to see those calls in our observability platform.*

Yes, they will. With OpenTelemetry tracing set up in the Anthropic SDK, the SDK traces the requests that your own code sends, and the events you send to a session are an example of those requests. Each one gets a span, emitted in your application and shipped by your OpenTelemetry exporter. The session itself and the agent's work inside it, such as model requests, are covered separately by API tracing. SDK tracing for Managed Agents is available on the Claude API, Claude Platform on AWS, and Claude Models on Google Cloud (Anthropic managed).